**The `mnt` line in `synthetic.conf`**

The `mnt` line maps `/mnt` to the directory that holds `memory` on a macOS host for Claude Managed Agents memory stores (beta). A tab separates its two columns:

```bash
printf 'mnt\tSystem/Volumes/Data/mnt\n' | sudo tee -a /etc/synthetic.conf
```

The command creates a missing file and appends another line on each run, so run it once. Beforehand, run `cat -et /etc/synthetic.conf`. Skip the append if you see `mnt^ISystem/Volumes/Data/mnt$`. Stop if a different line starts with `mnt`, since something else already defines `/mnt`. When the last line lacks `$`, end it with `echo | sudo tee -a /etc/synthetic.conf` first.